Agent work often needs different amounts of reasoning from one step to the next, and adaptive thinking suits that pattern because Claude decides afresh on every request whether to think and how much. Of the two Claude Platform APIs that support the feature, one has it permanently enabled: Managed Agents. Always on refers to the mode, in which Claude itself still makes the choice of whether a given request gets any thinking.